**zoom-video-sdk-macos skill: which files first?**

Begin with `macos.md`. The `zoom-video-sdk-macos` skill, part of the partner-built Zoom plugin in Anthropic's knowledge-work-plugins repository, has a numbered "Start Here" list of nine files:

1. `macos.md`
2. `concepts/lifecycle-workflow.md`
3. `concepts/architecture.md`
4. `examples/session-join-pattern.md`
5. `scenarios/high-level-scenarios.md`
6. `references/macos-reference-map.md`
7. `references/environment-variables.md`
8. `references/versioning-and-compatibility.md`
9. `troubleshooting/common-issues.md`

The order moves from the two concept files on lifecycle workflow and architecture to a session join example and high-level scenarios. Three reference files follow, and the common-issues troubleshooting file comes last.